# Workbook reference: the Excel file that `/comps` produces

In the financial-analysis plugin of Anthropic's anthropics/financial-services repository, the `/comps` command tells Claude to generate a comparable company analysis as an Excel file. The workbook has five components:

1. A header block with the analysis title, companies, date and units.
2. An Operating Statistics & Financial Metrics section.
3. A Valuation Multiples section.
4. A statistical summary for each metric.
5. A notes section that documents sources and methodology.

## Header and time bases

The command's output template fills the header with the sector, the company names, an as-of date and the unit:

```
[SECTOR] - COMPARABLE COMPANY ANALYSIS
[Company 1] • [Company 2] • [Company 3] • [Company 4]
As of [Date] | All figures in USD Millions
```

Revenue and EBITDA (earnings before interest, taxes, depreciation and amortization) are labeled LTM, meaning last twelve months, while Growth is labeled YoY, or year over year.

## Statistics rows

Below the company rows, the operating section and the valuation section carry an identical set of five statistics for every metric. The template marks each one with the Excel formula that computes it, using `=QUART` as its short form for a quartile formula.

| Row label | Template entry |
|---|---|
| Maximum | `=MAX` |
| 75th % | `=QUART` |
| Median | `=MEDIAN` |
| 25th % | `=QUART` |
| Minimum | `=MIN` |

## Cell conventions

Three rules from the command's quality checklist govern individual cells. Formulas must reference cells and contain no hardcoded values. Any hardcoded input needs a cell comment that names its source. Color separates the two kinds of cell, with blue for inputs and black for formulas.